Step by step, a developer at a sourdough-coaching service is mapping what he will click in the Claude Console to what his AWS identity must be allowed to do. He plans to bring the company's own key to a workspace.

On Claude Platform on AWS, this is customer-managed encryption keys (CMEK) setup, and the IAM principal that he signs in with needs an action for each task:

| Task | IAM action |
| --- | --- |
| Signing in | `aws-external-anthropic:AssumeConsole` |
| Adding a key | `aws-external-anthropic:RegisterKey` |
| Viewing keys | `aws-external-anthropic:ListKeys` and `aws-external-anthropic:GetKey` |
| Attaching a key | `aws-external-anthropic:UpdateWorkspace` or `aws-external-anthropic:CreateWorkspace` |

The last row is incomplete without AWS KMS permissions. To attach the key, the same principal also needs `kms:DescribeKey`, `kms:Encrypt` and `kms:Decrypt` on that key.